A security engineer at a logistics firm has developers running Claude Code, analysts working in Cowork, and other staff using Office Agents. She hears about agent mishaps days later and has no way to limit which tools those agents call.

Pluto Security's integration with the Claude Compliance API fits because it pairs real-time visibility with enforcement across all three. Pluto monitors agent activity, detects risks such as prompt injection and sensitive-data exposure, and identifies malicious ecosystem components. It also enforces policies on agent actions, MCPs, connectors, and tool usage.

The Compliance API, which lets security platforms monitor Claude activity, is available to Claude Enterprise plans and Claude Platform customers, though prompts and responses are unavailable through it for Claude Platform. In her Claude Enterprise organization, the Primary Owner enables it under Organization settings > API, an access key is created there, and the instance is connected to Pluto.